Where does the opt-in string go? A developer of a real-estate listing writer wants to try a Claude API capability that is still in beta, and she has started sketching a wrapper that attaches an HTTP header to each request her C# service sends.

Anthropic's C# SDK already has a place for it. Features behind the `anthropic-beta` header are requested on the beta client path, where the request object takes the flag in its `Betas` property:

```csharp
using System;
using Anthropic;
using Anthropic.Models.Beta.Messages;

AnthropicClient client = new();

var response = await client.Beta.Messages.Create(new MessageCreateParams
{
    Model = "claude-opus-5-6",
    MaxTokens = 4096,
    Betas = ["<beta-flag>"],
    Messages = [ new BetaUserMessageParam { Content = "Describe a two-bedroom loft." } ],
});

Console.WriteLine(response);
```

`<beta-flag>` is a placeholder for the feature's actual flag. One more change from her non-beta code matters: user messages on this path are `BetaUserMessageParam` objects, and `UserMessageParam` belongs to the non-beta `Anthropic.Models.Messages` namespace.